Skills, the `SKILL.md` folders that encode policy for Claude, get two indicators in Anthropic's AI-native SDLC playbook. The leading one is the time from the policy owner approving a policy change to the updated skill merging, taken from the PR on the skill folder. The lagging one is PR review findings that cite the policy, which should fall towards zero once the skill applies the policy as code is written. If they don't fall, the playbook says either the skill isn't triggering or its text has drifted from the official policy.